# How to size `API_TIMEOUT_MS` behind a Claude apps gateway

A Claude apps gateway is the service that developers sign in to from Claude Code and that sends their requests on to an upstream model provider. Teams sometimes lower `API_TIMEOUT_MS` so that Claude Code gives up on an unanswered request and retries sooner. The value has a floor: it must stay above the time the gateway needs to deliver the first bytes of a streaming response. Below that floor the request times out, every retry that waits equally long times out too, and the turn can end with `Request timed out`.

1. **Start from the upstream type.** With a `provider: anthropic` upstream, the value must exceed the longest time the upstream takes to send its first event. With any other upstream, take the longest time it needs to return response headers and stay more than 20 seconds above that.
2. **Check the gateway version.** A gateway older than v2.1.229 follows the `provider: anthropic` rule whichever upstream it uses.
3. **Add queueing time.** Each replica sends at most 256 requests upstream at once by default, and a request that arrives at the limit waits for a free slot. Include that wait.
4. **Add failover time.** When an upstream is down, the gateway waits on it before failing over, and that wait needs room as well.
5. **Compare with non-streaming calls.** The value also has to exceed the longest non-streaming request.
6. **Account for a first-byte deadline.** If developers set `CLAUDE_STREAM_FIRST_BYTE_TIMEOUT_MS` (Claude Code v2.1.307 or later on their machines), keep `API_TIMEOUT_MS` well above the body idle timeout. Otherwise a single unanswered re-send can finish the turn with the "No response from API" error.